**How do I ship a specialist helper in my Claude Code plugin, one that Claude can hand a job to and that works in its own context?**

That helper is a subagent: a separate assistant with its own instructions and its own context window, which takes a task delegated by Claude and returns a result. Each Markdown file under the plugin's `agents/` folder defines one. The frontmatter names the subagent and says when to use it, and the body of the file becomes its system prompt:

```markdown
---
name: security-reviewer
description: Reviews code changes for security issues. Use after edits to authentication or input handling.
model: sonnet
---

You are a security reviewer. Read the changed files and report injection, authentication, and secrets-handling risks.
```

For a second subagent, add a second Markdown file to `agents/`.